An accurate, current weather answer from Claude depends on live data that its training cannot supply. To get one, a developer working with Claude on Amazon Bedrock includes details about retrieving current weather in the first request. On seeing the question, Claude recognizes the need for that information and asks the developer's server for it. A weather API call made by the server produces the live data, which goes back to Claude to be combined with the original question. This whole exchange is an instance of tool use.